**Handling a complex feature with Claude Code**

For a complex feature, delay the code until Claude Code has both background and a plan. Start by locating the files that relate to the feature and having Claude read them. Next, explain what should be built and request a plan, stating explicitly that no code should be written at this point. Ask for the implementation only when the plan looks solid, so that the code rests on the earlier reading and planning. This sequence is called the planning-first workflow.